**Q: I'm new to Anthropic's Claude for Financial Advisors plugin. When I run `/pre-meeting`, what does the document it produces look like?**

The `/pre-meeting` skill, which builds a client review prep document, fills in a template stored at `skills/pre-meeting/templates/pre-meeting-template.md` in the GitHub repository anthropics/claude-for-financial-advisors. The title follows the pattern "[Client Household Name] — [Timeframe] Review Prep", with a line beneath it for the meeting date, time and location or Zoom, the date prepared and the advisor's name. Two unnumbered parts come first: an Executive Summary and a Data Note. The numbered sections follow, beginning with 1. Client Snapshot, 2. Relationship Signals, 3. Since We Last Met and 4. Portfolio Review.